**Replacing metaphor with the literal phrase**

"This point earns its keep" and "this point still matters" say the same thing, but only the second says it directly. Teaching Claude Fable 5.1 this distinction helps when its prose is too dense. Write an instruction that describes the habit of substituting metaphor and flourish for plain statement, and tell the model to choose literal wording whenever it exists. A user message is the better place for it, though the system prompt is allowed. The habit is named mannered prose, and a brief request to remove it often suffices:

```text
Please remove all mannered prose.
```